Two knowledge base articles should link to each other only when both are genuinely useful entry points. Outside that case, once article A points to article B, B shouldn't carry a link returning to A, since that would be a circular link. This guidance is one of the linking best practices in /kb-article, the article-drafting skill of Anthropic's customer-support plugin.